Civic IQ's listing in the Claude marketplace names 14 tools: account_details, create_alert, delete_alert, discover_contracts, find_nearby_agencies, find_vendors, get_contacts, get_workspace_signals, list_alerts, list_digest_workspaces, search_rfps, search_signals, search_vendor and get_signal. Civic IQ provides sales intelligence for companies that sell to US state and local government, and a user works with it by asking in plain language from inside Claude.